**`ALL_PROXY` and automatic certificate repair**

`ALL_PROXY`, when it is the only proxy variable set, no longer lets Claude Code's automatic certificate repair run behind a TLS-inspecting proxy. Claude Code 2.1.319 (November 6, 2026) made that change. The fix is to set `HTTPS_PROXY` to the proxy's http:// URL instead, as in this example with a placeholder address:

```bash
export HTTPS_PROXY=http://proxy.example.com:8080
```